While drawing an architecture diagram for a fitness coaching chatbot, an engineer couldn't explain how the API recognized a returning conversation and sent it directly to the backup model that had answered before.

The mechanism is sticky routing in server-side fallback, the beta (`server-side-fallback-2026-07-01`) on the Claude API and Claude Models on Google Cloud (Anthropic managed) that retries refused requests on another model. After a fallback model answers, the platform stores a hash of the conversation's start and the model's ID. It doesn't store the content. Later requests that set `fallbacks` and match go straight to that model.

There is an exception for the diagram's notes. Under zero data retention (ZDR), or with customer-managed encryption keys, nothing is recorded at all, so those requests have no sticky routing. Any cost estimate that assumes skipped attempts doesn't apply to them.